**Is there a trail of scripted changes?**

After each run, a university IT developer's script appends a line to a text file noting that it altered Claude's behavior in a department's Slack channel. The file lives on one server, and a colleague asks whether the platform keeps any record of its own.

It does. The script calls the Claude Tag API, a beta API limited to Claude Enterprise organizations that configures Claude Tag (Claude working as a teammate in Slack). A change made through this API records events in the Activity Feed. Anthropic publishes a reference called Claude Tag Activity Feed events for looking up the events that a change records, so the developer can match the script's operations to them.

A related question, which settings apply and where each comes from, is answered by auditing settings through the Claude Tag API, using an Enterprise Admin API key with the `read:claude_tag` scope.